**New to Claude Managed Agents here. After attaching a memory store, do I need to edit my system prompt to explain where the files are? I'm worried the agent won't know it exists.**

You don't need to mention it. For each memory store (a public beta feature: text documents that persist across sessions) attached to a session, the platform automatically injects a short description of the mount into the system prompt. That description covers four things: the store's name, its path, the `instructions` you set on the session's resource entry, and its access level. The path follows the pattern `/mnt/memory/<store-name>/`. If you want to give guidance on using the store in a given session, put it in `instructions`, for example "Check before starting any task." It then reaches the agent through that injected description.